An office manager at a tool-and-die shop has been told to get the team running with Claude for its quoting and reporting, and she doesn't know which of the shop's systems will work with it. Setup for Claude for Manufacturing, Anthropic's plugin for manufacturers, starts with a short instruction. On Team or Enterprise plans, she installs the plugin and tells Claude, "Set us up." Claude then does three things. It asks which systems the team uses. It tests the connectors, which are the plugin's links to Autodesk Fusion, Infor, Microsoft 365 and Oracle NetSuite. Finally, it reports which skills can't fully run yet, so she knows which of the plugin's 17 skills are not fully available to the shop at that point.